When a Claude request loses its cached message blocks but keeps its cached tool definitions and system prompt, two possible causes are worth checking against the previous request. One is an image added to or removed from any place in the prompt. The other is a different value for `tool_choice`. In prompt caching, each of these invalidates the messages cache alone.